**I just overwrote my client cert and key files and Claude Code didn't react at all. Shouldn't it notice the change?**

That silence is expected. Claude Code doesn't watch the mutual TLS (mTLS) certificate and key files, so nothing happens at the moment you replace them. The new pair gets presented at whichever of two points arrives first: the retry after a qualifying connection failure, such as a connection reset or TLS handshake error, or the next request after Claude Code applies settings. The reload on connection failures requires v2.1.232 or later.

Do the replacement before the current certificate and key expire. If you wait longer, Claude Code can load an already-expired pair the next time it starts.